**Q: I don't have the API token for my data source yet. I take it I have to get it before launch-your-agent can build the first version of my agent?**

You don't have to wait. The launch-your-agent skill, which builds agents on Claude Managed Agents, applies what it calls the "credential test": if the key or token isn't available right now, v0 (the first version) does without it. Claude can substitute public web content or samples you paste in, or it can mock the connector using the outbox or custom-tool pattern, with endpoint schemas taken from `mock-connectors.md`. Mocking shapes the agent's behaviour for the real system in advance. Once you have the token, the credentialed version, which keeps it in a vault, is swapped in.